The owner of a landscaping firm has just connected Zoho Books and asks what Claude can read from it without any uploads. The month-end-prep skill in Anthropic's Small Business plugin answers this in its Zoho Books reference, which lists what the connector holds. On the sales side there are invoices, estimates, sales orders and customer payments. On the spending side there are expenses and purchase orders. It also holds bank and cash accounts, with balances and a count of uncategorised transactions, and contacts, meaning customers and vendors, with a 1099 flag. The chart of accounts comes with balances when `list_chart_of_accounts` is called with `showbalance`. Finally there is the organisation record, which gives country, currency and fiscal year start. Bills, vendor payments, bank transactions, journals and reports are not on that list.